**`work.poller()` options across SDKs**

`work.poller()` (TypeScript: `new WorkPoller()`; Go: `environments.NewWorkPoller()`) polls the work queue of a self-hosted Claude Managed Agents (beta) environment and gives your code each claimed session. It has four options, and their spelling follows the SDK language:

| Python | TypeScript | Go |
| --- | --- | --- |
| `drain` | `drain` | `Drain` |
| `block_ms` | `blockMs` | `BlockMs` |
| `reclaim_older_than_ms` | `reclaimOlderThanMs` | `ReclaimOlderThanMs` |
| `auto_stop` | `autoStop` | `AutoStop` |